**Keeping an MCP app's data under host limits**

To stop a host application from cutting off an MCP tool result, a server can set its own ceiling of around 130KB and shed data in stages. Dropping rows comes last; before that, the server removes columns that the widget's rendering spec never references; and if `JSON.stringify(rows).length` already fits, nothing is removed and every row goes out in full. That ordered approach is the recommendation of `payload-budgeting.md`, a reference file of the `build-mcp-app` skill in the mcp-server-dev plugin from anthropics/claude-plugins-official.